Model support for Claude's `search_result` blocks, which make developer content citable, spans the 4.x and 5.x generations plus a preview model:

- 4.x: claude-haiku-4-5-20251001, claude-opus-4-5-20251101, claude-opus-4-6, claude-sonnet-4-6, claude-opus-4-7, claude-opus-4-8
- 5.x: claude-opus-5, claude-opus-5-5, claude-opus-5-6, claude-sonnet-5, claude-sonnet-5-5, claude-sonnet-5-6, claude-haiku-5-5, claude-fable-5, claude-fable-5-1, claude-fable-5-2, claude-mythos-5, claude-mythos-5-1, claude-mythos-5-2
- Preview: claude-mythos-preview

These twenty model IDs make up the supported list for the search results feature.